A 404 from the Security posture results endpoint in Claude Platform's Compliance API is what a caller gets after putting something other than a linked organization's `uuid` in the URL. To find a valid identifier, call List organizations in the same API and take the `uuid` of the linked organization you want. That value fills the `organization_id` slot of `/v1/compliance/organizations/{organization_id}/security_posture`.